Three IDs come together when Python code opens a Claude Managed Agents session for an agent whose MCP tools need authentication: the agent's, the environment's, and that of the vault holding the OAuth credentials. The first two are required by every session in this beta. The third is wrapped in a list and added to the same call as `vault_ids`.

```python
vault_session = client.beta.sessions.create(agent=agent.id, environment_id=environment.id, vault_ids=[vault.id])
```

Developers on Amazon Bedrock should expect differences, since most session code samples have to be adapted for that platform.